A tinkerer with her own copy of the Agent Battle workshop would like the bot to play on a newer Minecraft release. She finds the version number in the launch script and wonders whether changing it is all she has to do.

It usually is not. The Agent Battle bot server in anthropics/cwc-workshops pins the Minecraft server version to 1.20.4 in `server.sh`, the script that downloads and launches the server. The pin exists because the bot in `bot.js` is built on mineflayer, and 1.20.4 matches what mineflayer 4.20.x, the version its README calls current, supports cleanly. Bumping the Minecraft version usually means bumping mineflayer too. She should plan on two changes made together: a new Minecraft version in `server.sh` and a mineflayer version that supports it.